Before a planning meeting, a principal investigator wants to know what analysis work her team's assistant can take on, apart from looking things up in databases.

The third step of the `start` skill in the bio-research plugin, from Anthropic's anthropics/knowledge-work-plugins repository, tells Claude to list the analysis skills available in the plugin. There are five:

- Single-Cell RNA QC
- scvi-tools
- Nextflow Pipelines
- Instrument Data Converter
- Scientific Problem Selection

These skills are surveyed separately from the MCP servers, the data sources and tools that `start` checks in the step before. The investigator can bring this list of five to her meeting and match it against the team's plans. The first two concern single-cell data, the third runs nf-core pipelines, the fourth converts lab instrument output, and the fifth helps with choosing research problems.